**Passwords, consent, camera control, proxies and certificates**

Six concerns have a dedicated handler class in the Zoom Video SDK for Windows. Recording consent is assigned to `IZoomVideoSDKRecordingConsentHandler` and passwords to `IZoomVideoSDKPasswordHandler`. Camera control takes two classes: requests use `IZoomVideoSDKCameraControlRequestHandler`, and remote control uses `IZoomVideoSDKRemoteCameraControlHelper`. For proxy settings there is `IZoomVideoSDKProxySettingHandler`, and for SSL certificate info there is `IZoomVideoSDKSSLCertificateInfo`. This mapping comes from the API reference in the partner-built Zoom plugin, in Anthropic's knowledge-work-plugins repository.